With a week left before launch, Amara has three open items for her company's Claude rollout: the conversation record, where usage metrics go, and how long content is kept. She can get leadership's full attention for only one and needs to know which mistake would be permanent.

Retention is the one. In Claude Enterprise, the Compliance API (the record of conversation content plus audit log events) and OpenTelemetry export (operational telemetry sent to an observability stack) are toggles and destinations that can be changed at any time. Retention differs in kind: the setting itself moves freely, but the content it deletes doesn't come back.

Amara puts the retention window on the leadership agenda. She still aims to have the Compliance API on before members get access, because the stretch before recording starts has no content record behind it.